Someone capped at $0 is locked out as soon as their Claude Enterprise organization moves to usage-based seats, and someone capped at a very small amount like $1 may follow shortly. The reason is that the cap, which tracked only usage credits (labeled "extra usage" in settings) on a Standard or Premium seat, now tracks everything that person uses. This carried-over cap is the per-user spend limit.